Turning a call into follow-through, such as updating a CRM, starting a project, or sending an invoice, is a two-part job in one partner's account of Claude for Small Business: Zoom records what was said, and Bonsai converts it into work awaiting the owner's OK. Planning the week, tracking campaigns, and converting repeated tasks into workflows is credited by another partner statement to Claude working with the Atlassian connector, across Jira, Confluence, Loom, and Trello. Anthropic published both statements in its announcement of new workflows and integrations.